**Describe the task, not the tool calls**

An application that needs a script written and checked can state the goal in a user message and leave out the sequence of tool calls. The agent's model, for instance `claude-opus-5-6`, reads that message and decides which of its available tools to use. The developer controls what is available by configuring the agent's tools, ideally giving it only those it needs. This stage of tool selection is the agent loop, and Claude Managed Agents (beta) runs it for you after a user event reaches a session.